**My agent's tool calls all run on Anthropic's side within one API call. How can prompt caching help when I can't touch those inner iterations?**

You only need to mark the user message. In the Claude Cookbook's agentic search harness, a Python Messages API loop running `claude-sonnet-5-5` with server-side search, fetch and code execution, the user message's text block carries `cache_control`:

```python
messages = [
    {
        "role": "user",
        "content": [
            {
                "type": "text",
                "text": "Which three countries had the largest installed offshore wind capacity at the end of 2023?",
                "cache_control": {"type": "ephemeral"},
            }
        ],
    }
]
```

That one field switches on prompt caching for the whole request, so the server-side tool loop caches between its iterations. The harness tracks cache reads by summing `cache_read_input_tokens` from each response's `usage`.